# Advice column: "We use Claude on Google Cloud. Can our agent's tools run on our servers?"

*We reach Claude through Claude Models on Google Cloud (Anthropic managed). Our agent has to run build commands against files on our own machines. Which Managed Agents option fits, and how much do we have to write?*

The feature you are describing is the self-hosted sandbox. By default you would picture an Anthropic-managed cloud sandbox executing the agent's tools. A self-hosted sandbox moves tool execution, files and network egress into infrastructure you control. Anthropic keeps running the agent, and it still receives the inputs and outputs of those tool calls. If you wanted the whole Managed Agents service on your own infrastructure, and not only the sandboxes, that would be a different offering called self-hosted Claude Managed Agents. Your build scenario calls for the sandbox alone.

Your platform is covered. Self-hosted sandboxes are in beta on three platforms: the Claude API, Claude Platform on AWS, and Claude Models on Google Cloud (Anthropic managed). They belong to the Managed Agents beta, whose header is `managed-agents-2026-04-01`.

The amount of code is where your platform differs. Tool calls are executed by an environment worker, a process on your side that serves the work queue of a `self_hosted` environment. Prebuilt workers ship in four places:

- the `ant` CLI
- the Python SDK
- the TypeScript SDK
- the Go SDK

Sandbox providers, among them Cloudflare, Daytona and Modal, also publish platform guides of their own. On Claude Models on Google Cloud (Anthropic managed), however, you write your own worker, and it calls the Environments Work endpoints. Plan for that development work before you schedule your first session.